**Our chat app has a "no thinking" toggle for users. What should it send when the model is Claude Sonnet 5.5?**

Map the toggle to the lowest thinking setting that Claude Sonnet 5.5 accepts:

```
thinking: {type: "between_tools"}
```

This turns off up-front thinking. It comes with a condition: send it at `high` effort or below, where effort is the control for thinking depth, latency, and cost. The model's default effort on the Claude API is `high`, which meets that condition.

Don't wire the toggle to the `"disabled"` type, because Claude Sonnet 5.5 answers it with a 400 error. When the toggle is off and you send no such setting, adaptive thinking applies by default, meaning the model decides how much to think.